**Q: Our working group asked me to act as sponsor for an MCP SEP. I assumed it was just lending my name. Is there actual work?**

A: There is. The sponsor of a Model Context Protocol Specification Enhancement Proposal (SEP) is responsible for its status and labels and for tracking its implementation. In that role you will:

- review the proposal and request changes;
- present it together with the author;
- bring it to the Core Maintainers for review;
- verify the artifacts needed for Final status;
- make the status changes as the SEP moves through the workflow, in both the `Status` field of the SEP file and the matching PR label.

Moving the SEP forward is a responsibility you share with the author and the sponsoring group.